Re-running failures at higher effort (a first pass at a low Claude API effort level, then a retry of failed tasks at a higher one) is worth adopting for its saving, not for its accuracy lift. With Claude Opus 5.5 on a SWE-bench Pro subset, the policy passed slightly more tasks than running everything at `high`. Most of that small gain comes from having a second attempt at all: taking one `high` run and retrying its failures at `high` scores about the same, only for more money.